**Q: I heard Spotify has a kind of in-house app store just for prototypes. Is that right?**

That is correct, according to Niklas Gustavsson, Spotify's Chief Architect and VP of Engineering. In his Office Hours interview with Boris Cherny, the creator of Claude Code, he said: "We have an internal app store for those prototypes." Employees use it to share their own prototypes and to look at or try out what colleagues have made. It goes with the infrastructure Spotify built for creating end-to-end prototypes, meaning prototypes that span Spotify's mobile apps and its backend. Gustavsson also said that the people with prototypes in that store at the time of the interview ranged up to Spotify's co-CEOs.